For a genealogy service, a developer wants a panel for each family branch where a research agent's notes scroll in while they are written. She has live text working for the lead agent and expects the helpers to need a different mechanism.

They use the same one. In Claude Managed Agents (beta), each subagent has its own thread, and every thread's stream accepts the `event_deltas[]` opt-in that the session-level stream takes:

```
GET /v1/sessions/{sid}/threads/{tid}/stream?event_deltas%5B%5D=agent.message
```

Three rules shape the client. Previews cover plain assistant text only, so a reply sent to the coordinator never appears as a delta. Each connection needs its own accumulator, the buffer that collects incoming deltas, so four branch panels mean four buffers. The read loop should exit on `session.thread_status_idle`, and that event's `stop_reason` tells the panel why the thread went quiet.